During all-day workshops, a facilitator's note-taking assistant on the Claude API answers quickly until, some hours in, one question hangs noticeably in front of the room. The app uses compaction, which swaps older turns for a summary that the model writes on the server, and triggers it at a token threshold.

The pause follows from that trigger. The request that crosses the threshold writes the summary first, so whoever sent it waits for the summary before the answer.

Where an on-demand form of compaction is offered, the app can move that work off the facilitator's path. It sends a separate request in the background while there is still room, that request returns the summary, and no turn waits. The developer confirms availability in the current Compaction documentation, and checks recall on an eval, because compaction changes what the model sees.